A farm cooperative's data-cleaning agent runs on the Claude API, and its three test prompts each go wrong differently. The first says "tidy the harvest data", while the grader looks for a file called `yields.csv`. The second lists twelve numbered steps. The third is worded like a riddle to make it tough.

The first eval prompt is under-specified: a required output, filename or format is left unstated. The second is over-specified, a step-by-step recipe that leaves the model nothing to decide. The third gets its difficulty from obscure wording, so its score measures prompt-deciphering rather than the real difficulty of the problem.

A sound prompt states every required output, filename and format, describes the problem plainly, and leaves the method to the model. The developer names `yields.csv` and its columns, removes the steps, and lets messy data supply the challenge.